**Question:** Someone on my team says a light mechanical prompt audit, done before comparing Claude models and effort levels, is proven to rescue the cheap settings. True?

**Answer:** It isn't proven. The measured rescue, in which a mid tier's low-effort setting went from 0.64 to 0.98 in one migration, came from a round-3 cleanup driven by transcripts on the frozen model. Whether the lighter audit done before the model × effort grid recovers such settings alone is untested. There is a hint in its favor: in an earlier program, audited configurations scored far above those that only swapped the model, on the same eval, which suggests the audit recovers much of the gap. Treat that as suggestive evidence and not as a measurement.